**Is `closed` enough to mark a review done?**

*Q: Once the Safety Case JSON says `closed`, can I tick the box, or is there more to read?*

Read `status.reason` as well. In Enterprise Frontier Safeguards (beta), a Safety Case asks your team to investigate a set of messages, and its file sits under `review-cases/` in your Case bucket. This combination of fields confirms that Anthropic received your team's response:

```json
{ "status": { "type": "closed", "reason": { "type": "responded" } } }
```

You may instead find that `status.reason` is `null`. That value doesn't show that your response went missing, because it can appear even when Anthropic has the response. To resolve it on Claude Platform, read the Safety Case through the Safety Cases API, which always gives a reason.